**`unsupported_request_behavior`: dropping `thread` when storage fails**

`unsupported_request_behavior` is set when you create the SDK thread helper for Claude API message threads (beta). TypeScript, Java and PHP spell it `unsupportedRequestBehavior`, and Go and C# spell it `UnsupportedRequestBehavior`. With the value `continue_unthreaded`, the helper sends the conversation without the `thread` field when a continue request still gets a 404 directly after a replay. Such a 404 can mean that the API is unable to store the conversation, as with a very large one. Without this setting, the helper replays the conversation on every turn.